# Annotated files: one eval case, a PDF in and a web page out

Consider a Claude app that turns a product brochure into a landing page, evaluated with the claude-api skill's eval format. Case 3 involves two artifacts, and each is recorded in a different place.

**The brochure is an input**, so it is listed on the case's row in `results.jsonl`:

```json
"attachments": [{"kind":"pdf","ref":"baseline/inputs/case_3.pdf","alt":"source doc"}]
```

The full report viewer shows input attachments above the first user turn of the transcript.

**The landing page is an output**, so it is listed on the trace turn that produced it:

```json
{"role":"assistant","content":"...","attachments":[{"kind":"html","ref":"baseline/out/case_3.html"}]}
```

The runner writes that file under the variant directory, which is `baseline` here.

**Both `ref` values are relative to the flow root**, the `.claude/hillclimb/<flow>/` directory that the report builders read. This matters whichever builder runs. The full viewer has prebuilt rendering for input PDFs and images, computer-use screenshots, generated HTML, SVG and plots, and files that the model wrote, so the runner only fills the slot. The lite report renders none of these. It links the trace file, and the user opens the referenced paths directly.

**The `kind` value selects the display in the full viewer.** The brochure opens in the browser's native PDF viewer, and the landing page appears in a sandboxed iframe that scrolls. Had the app produced other files, `image` and `svg` would appear inline, `json` and `text` would appear in a `<pre>`, and anything else, such as a docx or pptx marked `file`, would become a download chip. Each display can be collapsed with its Hide/Show toggle.